SEP-986 (created 2025-07-16, Final status) includes a uniqueness rule for the Model Context Protocol (MCP): tool names SHOULD be unique within their namespace. The scope of the rule is the namespace, so two tools in one namespace should not carry the same name. The proposal also allows namespaced names built with characters such as `/` and `.`. As a historical record, SEP-986 defers to the current MCP specification for authoritative requirements.